Breach notification for data retained from Claude Fable 5 or any other Covered Model follows the terms of an organization's agreements with Anthropic and of Anthropic's Data Processing Addendum. A Covered Model is a Claude model that Anthropic has designated for additional safeguards, with prompts and completions retained for at least 30 days by default. The protection for that retained data comes from Anthropic's documented information security program.